Consider an export script that requests 500 records per call from `GET https://api.anthropic.com/v1/compliance/activities` and quits as soon as a call yields under 500. That script can stop early and miss entries, because the Compliance API Activity Feed from Anthropic may return a page smaller than `limit` while more activities are waiting. The correct exit condition reads a field in the response body: the script should continue until `has_more` is `false`.